**Skip for now** lets an end customer move into Anthropic's Verification Portal without linking the Claude Platform user profile they were invited to link. It sits beside **Link profile** on the **Link your partner profile** card, shown after login, which lists your platform, the user profile ID, the customer's organization and the invitation's expiry. The portal also shows your Anthropic organization's name. Choosing **Link profile** instead leads to **Profile linked**, after which the customer stays in the portal to view and apply for programs available to their organization.